`allowed-tools` is a YAML frontmatter field for Claude Code slash commands, and its purpose is to restrict tool access. Frontmatter is the optional block between `---` lines at the top of a command's Markdown file. The example value given by the plugin-dev command-development skill is `Read, Bash(git:*)`, written in the file as follows:

```markdown
---
allowed-tools: Read, Bash(git:*)
---
```